**Q: Do Claude Community Ambassadors get any say in the product, or is it just event hosting?**

They have a channel into product decisions. Anthropic gives Claude Community Ambassadors access to pre-release features and to Builders Council sessions, and it asks them to carry their community's perspective to Anthropic's product teams. Anthropic presents these as ways for Ambassadors to influence what gets built. Hosting meetups, workshops and hackathons is one part of the program; relaying what local builders think, and getting access to features before release, is another part that Anthropic lists under shaping the product.